A QA analyst named Sofia wanted Claude Code on Windows to use a particular Git install, so she put the path of `git-bash.exe` into her settings. The file exists, and no startup error stops her, yet Claude Code behaves as though she had configured nothing.

The file name is the problem. From v2.1.219, Claude Code honors `CLAUDE_CODE_GIT_BASH_PATH` only when it points to a file called `bash.exe`, `sh.exe`, `bash`, or `sh`. The `git-bash.exe` launcher from Git for Windows isn't on that list. With any other name, Claude Code ignores the variable, auto-detects Git Bash as if it were unset, and logs a warning that is visible with `--debug`. A path that doesn't exist gets the same fallback and warning.

Sofia points the variable at `bin\bash.exe` in settings.json:

```json
{
  "env": {
    "CLAUDE_CODE_GIT_BASH_PATH": "C:\\Program Files\\Git\\bin\\bash.exe"
  }
}
```